A service being moved from Claude Sonnet 4.5 to Claude Sonnet 4.6 touches two models, and each is described in detail in a different document. The model being left behind is covered at https://www.anthropic.com/claude-sonnet-4-5-system-card. The model being adopted is covered at https://www.anthropic.com/claude-sonnet-4-6-system-card. Those addresses open the Claude Sonnet 4.5 System Card and the Claude Sonnet 4.6 System Card, in that order.